Microsoft Foundry doesn't provide `POST /v1/user_profiles/{id}/action_urls`, the endpoint for creating a Verification Portal enrollment link. If your platform uses a Microsoft Foundry deployment hosted on Anthropic, you can still give an end customer that link. Make the call from the Claude API organization that created the customer's user profile.